The NPI Registry connector is an integration that gives Claude access to the CMS National Plan and Provider Enumeration System, known as NPPES. With it, Claude can validate, look up and search healthcare providers in the United States by their National Provider Identifier (NPI). The integration depends on Claude's ability to use remote connectors. An NPI record is not proof of a license, so active license status has to be confirmed with the state licensing board.